**I'm pretty new to Rust and want to try Anthropic's Claude SDK. How do I actually add it to my project? Do I download something from Anthropic's site?**

You get the Rust SDK for the Claude API from crates.io, and Cargo handles the install. Run this command:

```
cargo add anthropic
```

The package name to pass to `cargo add` is `anthropic`. That command is the starting step Anthropic gave when it announced the SDK in public beta on December 16, 2026. After installing the crate from crates.io, you can build with the Claude API in Rust using typed requests and responses.